A connect token for an MCP tunnel in Claude Enterprise is a sensitive credential: anyone who copies it could take requests that were meant for your MCP servers. The leak response exists to cut off that access. It covers setup tokens as well as connect tokens, and two situations call for it. The first is finding either kind of token somewhere other people can read it. The second is suspecting that someone has copied one, even without proof.